**Our Vertex AI setup in Claude Desktop has credential kind `interactive` plus a workforce audience. I thought the audience was enough to select Workforce Identity?**

It used to imply it, but Claude Desktop v1.40609.0 (2026-08-27) deprecated combining `inferenceCredentialKind: "interactive"` with `inferenceVertexWorkforceAudience`. State the intent explicitly. For Workforce Identity, set `inferenceCredentialKind` to `"workforce"`. If Google sign-in is what you meant, keep `"interactive"` and remove the audience.

The combination was accepted until October 7, 2026, 12:00 PM Pacific Time. After that, the audience no longer implies Workforce Identity, and `interactive` needs `inferenceVertexOAuthClientId`. Without that client ID, inference does not start.